**How the Claude Academy course on advanced MCP topics begins**

MCP stands for Model Context Protocol, an open standard. Claude Academy teaches it in a course titled "Model Context Protocol: Advanced Topics". The course has 11 lessons, and its contents are arranged in three parts: "Core MCP features" comes first, "Transports and communication" comes second, and "Assessment and next steps" comes last.

The opening part, "Core MCP features", treats three subjects: sampling, log and progress notifications, and roots. Every subject receives a pair of lessons, with one lesson on the subject itself and a walkthrough lesson directly after it. The six lessons run in this order:

1. Sampling
2. Sampling walkthrough
3. Log and progress notifications
4. Notifications walkthrough
5. Roots
6. Roots walkthrough

The fourth entry shows how the pairing works. "Notifications walkthrough" is lesson 4 of 11, and Claude Academy gives its length as 15 minutes. The lesson before it is "Log and progress notifications", which covers the same subject, and the lesson after it is "Roots", which starts the final pair of the part. Its title is shorter than that of its partner, so a learner scanning the list should read "Notifications walkthrough" as the walkthrough for log and progress notifications.